An HTTP 409 response while renaming a workload identity federation rule in the Claude API signals that the chosen slug is already used in the organization. Pick a different one built from lowercase letters, digits and hyphens, at least 1 and at most 255 characters long, such as `prod-deploy-pipeline`. The slug is sent as the `name` parameter of the beta Update Federation Rule request, where it replaces the current identifier.